# Code review: forced tool choice and a late reply in a revenue report agent

This review concerns an agent on the Claude Messages API that uses programmatic tool calling, the feature where Claude's code calls your tools from a code execution container (version `code_execution_20260120` or later). The agent has one tool, a customer revenue lookup.

**Comment 1: `tool_choice` names the lookup tool.** The tool's `allowed_callers` does not include `"direct"`, so this request will be rejected with an `invalid_request_error`. You could add `"direct"` to `allowed_callers`. Since the purpose here is to fetch many customers, I suggest the other fix: drop the tool from `tool_choice` and let Claude call it from code. Claude has been trained on a great deal of code, and with the tool exposed as a Python function, the repeated lookups become a loop in place of a string of model round trips.

**Comment 2: the application pre-summarizes results to save context.** Claude's code can do that filtering and aggregation itself, or write large outputs to files. Only the final output of the code enters the context window, and the model is not re-sampled between calls in one execution, which is where the latency gain comes from. Concise results are still worth returning.

**Comment 3: the worker queues results until just before `expires_at`.** That timestamp on the paused response falls after the call has already timed out. Claude's code waits roughly 4 minutes for a result and then stops. Reply immediately when the lookup finishes, and speed up the lookup if it is slow.